Elodie, a frontend developer, keeps a browser tab open on a teammate's proposed change and reloads it every few minutes to see whether the automated checks have finished. Her own work depends on that change, so she can't simply forget about it.

Claude Tag can do the watching for her. Once a pull request exists, Claude subscribes to it and posts in Slack when its CI status changes. It makes no difference whether Claude or a person opened the pull request, so her teammate's change qualifies.

In a channel that has a code connection such as GitHub, Elodie gives the number and the repository:

```text
@Claude watch PR #482 in acme/data-pipeline. When CI finishes, post the result here, and tag me if anything failed.
```

The result is posted in the Slack thread, and she can close the tab.